What each agent cost and how much of the weekly limit is the user's part are two of the things an Abo Fles user can see in a pane next to the chat. The same pane covers the state of the work: the next thing to do, whatever is currently running, and the point where the user stopped. Every setting can also be edited there. This is how the Claude marketplace listing describes Abo Fles Pane, a plugin that requires the Abo Fles plugin.